**`container` and the continuation of a paused turn**

`container` is a field that a Claude Messages API response can include, for example when the code execution tool is in use. If it appears on a response whose `stop_reason` is `pause_turn`, which means the server-tool loop reached its iteration limit, the continuation request should send the container's ID back. Doing so lets the turn keep its files. The ID travels in addition to the unchanged assistant content and the same `tools`.